For `/draft` to work from local court rules and `/ramp`, the student onboarding command, to draw on the clinic's handbook, a supervising attorney needs to spend around 15 minutes on setup instead of 2. The longer interview also records ethical preconditions, sets the triggers for supervision flags, captures semester dates, and builds per-practice-area document templates from the clinic's filings. That is the full setup path of the cold-start-interview skill, part of the legal-clinic plugin in Anthropic's claude-for-legal repository.